**Writing retry logic for schema-constrained Claude calls through the OpenAI SDK. When output stops on `length`, can I salvage the partial JSON or loop until it works?**

Do neither. In the OpenAI SDK compatibility layer, a `response_format` request that ends with `finish_reason: "length"` may hold truncated JSON or none at all. On models later than Claude 5.5, the same value can also signal a response that doesn't match your schema.

Build the logic in two steps. First, throw the output away and send the request again with a larger `max_tokens` or `max_completion_tokens`. Second, if that attempt also finishes with `"length"`, stop retrying. At that point, compare your prompt with your schema and confirm that both ask for the same keys and values.